A graduate student runs the board setup twice. At her own terminal it asks whether to install a missing piece. Inside her lab's automated pipeline it asks nothing and only prints advice. She wants to know why.

Both runs hit the startup preflight in `onboard.py`, the orchestrator of the m5-onboard skill in the cwc-makers plugin (Anthropic's claude-plugins-official repository). If `esptool` is missing, or `pyserial` when `scripts/vendor/` has been pruned, it lists what is needed and asks whether to install now. On `Y` or Enter it runs this in the current interpreter and then verifies:

```
python -m pip install --user <missing>
```

Inside a venv the `--user` flag is dropped so the package lands in the venv's site-packages. Non-interactive callers, such as piped stdin or CI, get a manual-install hint instead of a prompt, for example `python -m pip install --user esptool`.